`CLAUDE_CONFIG_DIR`, as set for a wrapper script by a Claude Code self-hosted runner, is the per-session Claude config directory. It is written at session start from a snapshot of the runner host's config, which the runner captures at its own startup. Writes to the directory are isolated to that session. After the session ends, the directory stays under `<base-dir>/_sessions/` unless you start the runner with `--remove-session-state`. Self-hosted environments are in public beta on Team and Enterprise plans.